**Q: I'm new to the deal team and keep seeing "DealCentre AI" in the Claude marketplace. What actually is it, and who makes it?**

DealCentre AI comes from Intralinks. Its Claude marketplace listing describes it as Intralinks' "AI-enabled dealmaking platform," and names three uses: due diligence for mergers and acquisitions (M&A), divestitures, and other secure financial transactions. So the platform is not limited to acquisitions, at least by the listing's own description. The marketplace entry, titled Intralinks DealCentre AI, is an MCP (Model Context Protocol) server that connects Claude to a user's deals on that platform, which means the name refers both to the underlying dealmaking product and to the connector for it.